**Q: Is an AI model's politeness something that just emerged on its own once the models got big enough?**

No. Claude Academy's course on AI capabilities and limitations teaches that an AI model's politeness, helpfulness and caution are not emergent magic. They are trained in, layer by layer. Pretraining comes first and builds a system that continues text, and fine-tuning then adds assistant behavior on top. Each of these training stages leaves what the course calls fingerprints: specific, predictable marks on how the system interacts with you. Because the marks are predictable, you can name them in advance and look for them in the responses you get on your own tasks.